A custom slash command called `/frontend:component` in Claude Code takes its name from the file `.claude/commands/frontend/component.md`, with the `frontend` subdirectory acting as a namespace. Without that namespacing, the same file was named simply `/component`. Anthropic restored subdirectory-based namespacing for custom slash command names in version 1.0.45 of Claude Code, its terminal coding tool.